**Design note: ingesting Access Transparency events**

This note describes how an existing Compliance API log pipeline handles Access Transparency, the Claude Platform capability that records access to customer content by Anthropic personnel.

*Transport.* The collector keeps its current endpoint and its current Compliance Access Key. Access Transparency places its activities in the Activity Feed, so the export jobs, audit tooling and SIEM (security information and event management) connection already built for the Compliance API continue to apply.

*Classification.* The pipeline separates three kinds of entries. An `anthropic_access` activity means an Anthropic employee viewed retained covered content, and one is written per view. A `cmek_preserve` record marks content preservation, where CMEK stands for customer-managed encryption key. It is the only Access Transparency event that automated processing can initiate, so the pipeline does not count it as a human view. The organization's own API calls, admin actions and Compliance API reads arrive as standard Activity Feed event types and belong in a third group.

*Integrity.* Access Transparency events are tamper-evident through the transparency log, which is in beta. The log is append-only and signed, and the organization can verify it independently of Anthropic's serving systems. Timing matters: an event is committed to the log when it is recorded after the organization's log was created. Any verification job should therefore note when the log was created and scope its checks to events recorded after that point.